**Q: Two of my pages overlap in search. My understanding is that `sc-competing-url-treatment` won't just merge them on its own. Correct?**

That's correct. As listed in the Claude marketplace, this skill from the Search Console Skills plugin by Automations.app evaluates the evidence about overlapping URLs and then designs an editorial treatment decision that is reversible. Two limits are stated alongside that. The skill does not assume cannibalization, the situation in which a site's own pages compete at each other's expense, and it does not automatically consolidate pages. For your two pages, the result would be a treatment decision that can be undone.